**Does Claude's script start over from line one every time I return a tool result? I'm worried about repeated database queries.**

It doesn't restart. With programmatic tool calling on the Claude API, where Claude's code calls your tools inside a code execution container (`code_execution_20260120` or later), the code picks up at the point where it paused and processes your result.

The response to your continuation then goes one of two ways. It may pause again with more programmatic `tool_use` blocks, which you answer the same way. Or the code execution completes and Claude continues the turn. Resuming depends on your request including the paused response's `container` ID and the same `tools` array, with the code execution tool still in it.